Existing workers can be reused when moving from the hosted Claude Managed Agents service to a self-hosted server. Each session's image should be checked against the custom sandbox image requirements. Session containers should receive the work item's secret in place of the environment key, along with a server address they can reach. The polling process must start with `histchars`, `HISTFILE`, and `INPUTRC` set. That process also takes the three `export` values printed by the admin CLI, `cma-server-admin`: `ANTHROPIC_BASE_URL`, `ANTHROPIC_ENVIRONMENT_ID`, and `ANTHROPIC_ENVIRONMENT_KEY`.